A Zoom Cobrowse JWT (JSON Web Token) has to carry the required claim names exactly as specified. The Cobrowse runbook of the Zoom plugin for Claude gives `user_id` as its example and rules out custom aliases in place of such names. If the claim names are wrong, the token is rejected before any session logic runs.